An interior layout app lets users go back and reword any earlier message in a chat. It also adds a paint-matching tool halfway through when someone upgrades, and it refreshes the system prompt with each new room. All three changes touch parts of a conversation that Claude has already reasoned about.

On the Claude Messages API, that reasoning travels in thinking blocks, which the app returns with the history so that Claude keeps its earlier work. Changing the system prompt, the tools, or earlier messages can make the thinking blocks that come later in the conversation invalid.

Before shipping these features, the developer checks each edit against Claude Platform's preserved thinking rules, which say which edits are safe. The ordinary way to continue a chat is to append Claude's whole response unchanged and then add the next user message.